**Behavioral instructions for Agent Skills**

Behavioral instructions are a short block of text that an agent with Agent Skills support places alongside the skill catalog, the list of available skills shown to the model. The block says that skills exist and explains how and when to load them. Its wording depends on the activation mechanism the agent supports: reading `SKILL.md` files with a file-read tool, or calling a dedicated activation tool. It should stay concise, because the detailed guidance for a task arrives with the skill's own content after loading.